`content: null` on a `compaction` block means that threshold compaction (beta, Claude Messages API) produced no summary. One known cause involves requests that define `tools`: during the internal summarization step, the requested model occasionally calls a tool rather than writing the summary. Python code that rebuilds its history can test for this first:

```python
compaction_block = next(
    (block for block in response.content if block.type == "compaction"), None
)
if compaction_block is not None and compaction_block.content is None:
    print("No summary was generated; keep the full history")
```